# Before and after: extending Claude Code with MCP servers, hooks, plugins and skills

Claude Code can be extended with MCP servers, which supply tools; hooks such as PostToolUse, which run after a tool call; plugins; and skills. Versions 2.1.121 and 2.1.126 changed each of these.

| Area | Before | After |
|---|---|---|
| MCP startup errors | A server that hit a transient error stayed disconnected | It auto-retries up to 3 times (2.1.121) |
| MCP tool availability | No `alwaysLoad` option | Setting `alwaysLoad` to `true` in a server's config makes all its tools skip tool-search deferral (2.1.121) |
| PostToolUse output replacement | MCP tools only | All tools, through `hookSpecificOutput.updatedToolOutput` (2.1.121) |
| Orphaned plugin dependencies | No `claude plugin prune` command | The command removes orphaned auto-installed dependencies (2.1.121) |
| `claude_code.skill_activated` event | No `invocation_trigger` attribute | It carries the attribute and fires for user-typed slash commands (2.1.126) |

A few details complete the comparison. The `alwaysLoad` option belongs to one server's configuration, and its effect is that every tool from that server is always available. For plugins, there is a second route besides the standalone command, since `plugin uninstall --prune` cascades.

The skill event is part of Claude Code's OpenTelemetry output. Its `invocation_trigger` attribute takes the value `"user-slash"`, `"claude-proactive"` or `"nested-skill"`, which lets a team separate skill activations by what triggered them.